Third-party licenses and other restrictions, such as related patents and trademarks, must be detailed completely in a submission to Anthropic when the Contributor personally knows of them and they are associated with any part of the Contribution. The Contributor also represents that each Contribution is their own original creation, while work submitted on behalf of others falls under section 7. These duties come from Section 5, Original Creation, in version 2.2 of the Individual Contributor License Agreement for Claude for Financial Advisors.